To look up transit times from a chat with Claude, a merchant has `analytics_analytics_get_carrier_transit_times` for carriers and `analytics_analytics_get_shipping_option_transit_times` for shipping options. Brand lookups are covered by `brands_brands_get_all_brands`, which gets every brand, and `brands_brands_get_brand_by_id`, which gets a single one by ID. All four tools appear in the Claude marketplace listing of the Sendcloud plugin, the connection between Claude and the Sendcloud shipping platform.